**Making automated jobs ask again every quarter**

Rafael, an IT lead, wants recurring jobs in Claude Desktop on 3P (third-party) to get fresh permission every 90 days. So far he has emailed reminders asking staff to re-approve.

The key `mcpScheduledTaskApprovalLifetimeDays` ("Scheduled-task tool approval lifetime") does this. It takes an integer from 0 to 3,650, exists since version 2.7032.0, and sets how many days a scheduled task reuses a persistent MCP tool approval before asking again. `0` is off. Left unset, there is no limit, except for folder deletes, which get 30 days.

```json
{
  "mcpScheduledTaskApprovalLifetimeDays": 90
}
```

Code is an exception. Any allow rule in a user's or a project's Claude Code settings keeps allowing the tool, even at `0`, until someone removes it. Earlier approvals were usually saved as such rules, so Rafael should check for them.